**Replacing or clearing a mod's title bar color**

A Claude Code colors mod may give a session window's title bar a tint you don't want, by setting a hex color named `bg-title-bar` (supported from Claude Desktop v19.28495.1, or v19.56994.1 with a third-party provider). You can pick another color, or pick none, and your selection wins over the mod's. Open the Code tab session in its own window, look in that window's title bar, and use the **Window options** button.